"Set up auto-reload" is the button in the Credit balance section of the Claude Console Billing page that configures automatic credit purchases. It reads "Manage auto-reload" if the feature is already on. Enter the trigger balance in "When credit balance reaches" and the target in "Bring credit balance back up to," then click "Turn on," or "Update" for existing settings. If the balance is already at or below the minimum, the button reads "Turn on and purchase" or "Update and purchase," and the organization is charged right away to reach the target, plus applicable taxes.